A payments lead eased review for her own team's changes, then noticed that a pull request with mostly outside commits got the easier treatment after one teammate pushed to it. Her Claude Approvals condition in `.claude/approvals.yml` read `"ANY pr/authors = acme/payments"`.

The facts `pr/authors` and `pr/approved_by` are lists, so a condition writes `ANY` or `ALL` before them. When the condition makes the verdict lighter, the right choice is `ALL pr/authors`, because with `ANY` one listed author relaxes the rule for everyone else's commits.

```yaml
# under rules
  - purpose: "Two people, or one when only the payments team wrote it."
    paths: ["payments/**"]
    verdict: { claude: comments, seats: 2 }
    override:
      - { if: "ALL pr/authors = acme/payments", verdict: { claude: comments, seats: 1 } }
```

A condition that makes the verdict stricter uses `ANY pr/authors`, because with `ALL` one unlisted author switches the condition off. A test for an empty list omits both words, as in `"pr/approved_by = empty"`.